**I'm modeling the Claude API refusal `stop_details` object in our types. Which fields have to be optional?**

Three of them depend on how the request was made:

- `fallback_credit_token` shows up with one of the fallback credit betas.
- `fallback_has_prefill_claim` has the same condition: one of the fallback credit betas.
- `recommended_model` is included only if the request set `fallbacks`.

Treat `recommended_model` as a suggestion. The API doesn't promise that your request is valid for the model it names, so code that retries there must be ready for the request not to fit. Separately, make `category` and `explanation` nullable, since both come back `null` on a refusal that matches no named category.